**Chicken-and-egg problem: can Terraform create the federation rule that gives my pipeline `org:admin`?**

No. A federation rule with the `org:admin` scope can be created only in the Claude Console, even though the Anthropic Terraform provider (beta) has an `anthropic_federation_rule` type.

For a pipeline that manages organization resources on the Claude API, two conditions have to hold. The rule carries the `org:admin` scope, and it targets a service account whose `organization_role` is `admin`.

Make the rule in the Console, then have the pipeline authenticate through a Workload Identity Federation profile selected with `ANTHROPIC_PROFILE`. Avoid the federation environment variables such as `ANTHROPIC_FEDERATION_RULE_ID`, which fail where an identity token is accepted only once, as on GitHub Actions by default.